As soon as Claude Opus 5.5 finishes a cut list, a woodworking app knows that the hard part is over. The developer would like to record the downshift right then, before the woodworker types again, but wonders which reply it will affect.

With per-message effort, a beta feature of the Claude API, an effort-only `system` message placed after an `assistant` turn takes effect at the next `user` turn with new input. This order therefore lowers the level for the last question:

```python
messages = [
    {"role": "user", "content": "Make a cut list for a pine bookshelf."},
    {"role": "assistant", "content": "2 sides, 4 shelves, 1 back panel."},
    {"role": "system", "content": [], "output_config": {"effort": "low"}},
    {"role": "user", "content": "How many pieces is that in total?"},
]
```

The request must carry the `mid-conversation-output-config-2026-07-01` beta header and keep its top-level effort value. `low` then stays in force until a later message changes it.